# Mock interview: what do you know about Claude Sonnet 5.5 requests?

**Interviewer:** Your agent calls Claude Sonnet 5.5 on the Claude API and should skip thinking. What do you send?

**Candidate:** `thinking: {type: "between_tools"}`. The value `disabled` earns a 400 starting `To turn thinking off on this model, send "thinking": {"type": "between_tools"} instead of {"type": "disabled"}.` I could also keep thinking on and pick a lower effort.

**Interviewer:** So your parser can ignore thinking blocks?

**Candidate:** No. Claude Sonnet 5.5 stops thinking before it responds, yet the brief updates it writes between tool calls are delivered as thinking blocks.

**Interviewer:** What breaks that mode?

**Candidate:** Effort `xhigh` or `max`, where the error says to use `high` or below or to enable thinking. Placing `display`, `budget_tokens` or `block_binding` next to it is a 400, and so is changing effort on an individual message.

**Interviewer:** Could a shared config apply it to Claude Sonnet 5.6?

**Candidate:** It would fail. Any other model, including Claude Sonnet 5.6 and Claude Opus 5.6, returns `"thinking.type.between_tools" is not supported for this model.`

**Interviewer:** The agent rewrites earlier messages. Any risk?

**Candidate:** Yes. The history-editing check, which detects that the system prompt, tool list or an earlier message changed after a thinking block was produced, applies to Claude Sonnet 5.5 blocks. With `prefix_mismatch_behavior` unset, a failing request may or may not receive the 400. That setting lives under `thinking.block_binding`, which this model accepts only with thinking on.

**Interviewer:** Last one: the advisor tool names its own `model`. Which values fail when Claude Sonnet 5.5 is the executor?

**Candidate:** Claude Opus 4.8, Claude Opus 4.7, Claude Opus 4.6, Claude Sonnet 5 and Sonnet 4.6 each return a 400.